"DATA FILE VERIFICATION" is the summary Claude must print to the user in Phase 7 of the S&P Global plugin's `earnings-preview-single` skill, after reading the intermediate files. It lists all 11 files as loaded, with a line count for text files and a row count for CSV files. If any file is missing or empty, Claude is told to stop, say which file failed, and not generate the report. The required format begins:

```
--- DATA FILE VERIFICATION ---
1. company-info.txt        ✓ loaded ([N] lines)
2. transcript-extracts.txt ✓ loaded ([N] lines)
3. financials.csv          ✓ loaded ([N] rows)
```